A systems administrator has a list of Zoom user IDs and wants every lookup result in one array, without sending all the calls in a single burst.

The request queue example in the partner-built Zoom plugin's rate-limiting guide shows the pattern. `ZoomRateLimitedQueue` is the guide's class that holds requests and releases them at a controlled pace:

```javascript
// Usage — process 10 requests/sec max
const queue = new ZoomRateLimitedQueue(10, 100);

const userIds = ['user1', 'user2', 'user3', /* ... */];
const results = await Promise.all(
  userIds.map(id =>
    queue.add(() => zoom.request('GET', `/users/${id}`))
  )
);
```

The guide describes `new ZoomRateLimitedQueue(10, 100)` as processing 10 requests per second at most. Each call is wrapped in a function and passed to `queue.add`, so the queue decides when it starts. Because `queue.add` returns a promise that settles with the request's outcome, `Promise.all` gathers the results once the calls have finished.